Era detection is how a Model Context Protocol (MCP) client tells a modern server (per-request metadata, revision `2026-07-28` and later) from a legacy one (`initialize` handshake, `2025-11-25` and earlier) when it must work with both. The mechanics depend on the transport. On stdio, the client probes with `server/discover` and falls back on any error that is not a recognized modern error. On Streamable HTTP, it attempts a modern request and inspects the body of a `400 Bad Request` before falling back.